**Q: I found a folder called `how-we-claude-code` on GitHub. Is that an official Anthropic project I can send pull requests to?**

It comes from Anthropic, but pull requests are not accepted. "How We Claude Code" is one of the workshops in the repository anthropics/cwc-workshops, which collects materials from the Code with Claude workshops that Anthropic runs. It lives in the `how-we-claude-code/` folder of that repository. Its README labels it a workshop sample and says: "Not maintained and not accepting contributions." The repository as a whole carries the same notice. You can read the material and work through it, but nobody is maintaining it and outside changes are not being taken.